# Questions and answers: one Agent Skill, two upload paths

A team at a Claude Enterprise organization has a custom Agent Skill, a directory of instructions and scripts for Claude. They plan to use it in Claude Cowork and in an application built on the Claude API. The organization has automated Skill content scanning turned on.

**Will the Cowork upload be scanned?**
Yes. Once the setting is on, scanning applies to Skills that members upload or edit in claude.ai or Cowork from then on.

**What is the scan looking for?**
Signs of malicious behavior. Examples are instructions that tamper with Claude's safeguards, code execution that is hidden, and data being transferred to an outside service.

**Can members use the Skill while the scan is running?**
No. An incomplete scan blocks the Skill, just as a failed scan does. A pass with a warning is different: the Skill remains available behind a caution notice.

**Who can act on a failed result?**
Organization owners can allow some failed Skills. Members can do so too if their custom role can manage **Libraries**.

**Does the scan run when the Skill is uploaded for the API application?**
It doesn't. The Claude API is outside scanning's coverage, so a Skill uploaded through the Skills API at `/v1/skills` goes unscanned.

**Would uploading from the Claude Console change that?**
No. Console uploads go through the Skills API and aren't scanned either.

**What protects the API deployment?**
The team should rely on the manual review checklist for Skills, together with version pinning.